**Q: A developer already has a marketplace called `your-marketplace` in their own Claude Code settings. If I add one with that name in managed settings, do the fields get combined?**

They don't. A marketplace entry in managed settings replaces a lower-precedence entry with the same name, and the two entries' fields never merge. Managed settings are the organization-wide policy, and they take precedence over every other scope in Claude Code.

Suppose the developer's entry sets `autoUpdate` and your managed `extraKnownMarketplaces` entry lists only `source`. The developer's `autoUpdate` value doesn't carry over into the managed entry. Write the managed entry with every field you want it to have, including `source` and `autoUpdate`.